The same random-looking string shows up three times in a decoded agent token, and a developer at a team wiki host suspects a duplication bug while choosing database keys.

The repetition is by design. In a Claude Managed Agents workload authorization grant (beta, available by request), a JWT that identifies an agent and its organization, the identity claims build on each other:

```json
{
  "iss": "https://identity.anthropic.com/issuers/iss_abcdefghijklmnopqrstuv",
  "tenant": "iss_abcdefghijklmnopqrstuv",
  "agent_id": "agent_011CYm1BLqPXpQRk5khsSXrs",
  "sub": "wimse://identity.anthropic.com/issuers/iss_abcdefghijklmnopqrstuv/agent/agent_011CYm1BLqPXpQRk5khsSXrs"
}
```

`iss` is the customer's issuer URL, and the ID at its end is opaque. `tenant` repeats that ID by itself. `sub` identifies the agent and is built from `tenant` and `agent_id`. For the wiki's records, an agent is identified by the combination of `iss` and `sub`, after `iss` has exactly matched a stored customer issuer.